`networkPolicy` joins the forward proxy values of a Claude Enterprise MCP tunnel only when you use the Helm chart's egress policy. Otherwise, omit it from `values.yaml`.

```yaml
networkPolicy:
  egress:
    enabled: true
    anthropic: {port: 3128, cidrs: [10.20.0.15/32]}
    mcpServers:
      - {labels: {app: docs-mcp}, namespace: docs, port: 8080}
      - {cidr: 10.0.12.7/32, port: 9000}
```

Here `anthropic` carries the port and IP ranges of the forward proxy. `mcpServers` lists your own MCP servers, and it must include any in the release's namespace: the default rule allowing pods there ends with the first entry.